**Getting an access token from three account values**

Olu, a solo developer making a scheduling tool for real estate agents, holds an account ID, a client ID and a client secret for his Zoom app. He needs the exact request that turns them into something his API calls can use.

The `TokenBroker.refresh()` method in the Zoom plugin for Claude (guide: "Meeting + Webhooks + OAuth Refresh Orchestration") shows it:

```ts
const q = new URLSearchParams({ grant_type: 'account_credentials', account_id: this.accountId });
const basic = Buffer.from(`${this.clientId}:${this.clientSecret}`).toString('base64');

const res = await fetch(`https://zoom.us/oauth/token?${q.toString()}`, {
  method: 'POST',
  headers: { Authorization: `Basic ${basic}` },
});

if (!res.ok) throw new Error(`token_refresh_failed:${res.status}`);
```

The grant type and account ID travel as query parameters. The client ID and secret, joined by a colon and base64-encoded, go in the `Authorization: Basic` header. A non-OK response throws `token_refresh_failed:<status>`. On success, the method stores `access_token` and sets the expiry to `Date.now() + data.expires_in * 1000`, because the broker tracks `expiresAt` in milliseconds.